Should a drain loop filter out work that is not a session before calling the handler? For a self-hosted Claude Managed Agents worker, no. The poller may yield such items, and the loop passes them along like any other, since the skipping happens inside the SDK's item handler. That handler is `handle_item` in Python (`handleItem` in TypeScript, `HandleItem` in Go), and its behavior makes a `work.data.type` check unnecessary.